An operations lead at a logistics firm has inherited a dozen scripts from former colleagues. She has heard that two Anthropic models no longer work and wants to know exactly what text to search for in the configuration files.

Anthropic's retirement announcement of June 15, 2026 named two model IDs, the strings that an application sends to the Claude API to choose a model:

```
claude-sonnet-4-20250514
claude-opus-4-20250514
```

The first is Claude Sonnet 4 and the second is Claude Opus 4. Both are retired, and all requests to them on the Claude API return an error. She searches every script and settings file for those two strings. Each match marks an application that is still calling a retired model and needs a different model ID.